`/ship`, the Claude Code command that opens a pull request or merge request, never pushes the default branch. It needs a branch that it can commit to and push. If it prints `you're on the default branch, which /ship never pushes`, move your commits to a new branch, for example from your shell, and then run `/ship` again with the same arguments:

```bash
git switch -c <branch>
```